**I'm new to Docker. I built the `research-agent` image from the Claude Cookbook's "Hosting your agent" recipe. How do I give it one question and my API key?**

Use ephemeral mode, which the recipe calls Tier 1a: the container runs the Claude Agent SDK (Python) research agent once, prints the result and exits. Set `ANTHROPIC_API_KEY` in `hosting/.env` and pass that file with `--env-file`. The question travels in an environment variable named `PROMPT`:

```bash
docker run --rm --env-file hosting/.env \
  -e PROMPT='What is the Claude Agent SDK, in one paragraph?' \
  research-agent
```

By default the hosting layer uses `claude-sonnet-4-6` to keep test requests cheap. To match the original research agent's configuration, add `MODEL=claude-opus-4-6` to `hosting/.env`.